**The `citations` array on response text blocks**

In a Claude Messages API response, `citations` is an array attached to an individual `text` block. When a supported model such as `claude-opus-5-6` answers from `search_result` blocks (your text, supplied with a source and title) with citations enabled, its `content` can hold several text blocks. Those that draw on a search result carry the array. Connecting text can appear without it, like the first block here:

```json
{
  "role": "assistant",
  "content": [
    {"type": "text", "text": "To begin, "},
    {
      "type": "text",
      "text": "sign up for an account.",
      "citations": [
        {
          "type": "search_result_location",
          "cited_text": "Sign up for an account first.",
          "source": "https://docs.company.com/quickstart",
          "title": "Getting Started Guide",
          "search_result_index": 0,
          "start_block_index": 0,
          "end_block_index": 1
        }
      ]
    }
  ]
}
```